`cache_control: { type: "ephemeral", ttl: "1h" }` is the form of the Claude API prompt caching marker that requests a 1-hour TTL (time to live) in the Anthropic Ruby SDK. It differs from the basic marker, `{ type: "ephemeral" }`, by a single added key. For a system prompt, it sits on the last text block of `system_:`.

```ruby
system_blocks = [
  { type: "text", text: long_system_prompt,
    cache_control: { type: "ephemeral", ttl: "1h" } }
]

client.messages.create(
  model: :"claude-opus-5-6",
  max_tokens: 16000,
  system_: system_blocks,
  messages: [{ role: "user", content: "Summarize the key points" }]
)
```